**Troubleshooting: `"drop_block"` doesn't work through a gateway**

*Situation.* An application condenses older turns of a Claude Sonnet 5.6 conversation into its own summary, keeps the latest turns, and calls the Claude API through a company gateway. Claude Sonnet 5.6 has preserved thinking, so requests face the prefix check, which verifies that the content ahead of a thinking block is unchanged.

*Why the kept turns fail.* Their thinking was produced after messages that the summary has replaced. With those messages gone, the thinking can't pass the check. Cutting old turns without a summary has the same effect.

*Symptom: `"drop_block"` can't be selected.* Check whether the gateway filters requests down to fields it recognizes. Such a gateway has to admit `thinking.block_binding`, and it has to let the beta `thinking-binding-controls-2026-08-01` through in the `anthropic-beta` header. Until both are allowed, the option is unavailable to anyone behind it.

*Symptom: a 400 error appears after the setting is added.* One cause is a half-forwarded request, where the gateway sends `thinking.block_binding` onward but drops the beta header. The API answers that combination with a 400 error. Compare the headers the application sent with the ones that left the gateway.

*Fix on the application side.* Sending `"drop_block"` is one of two remedies. The other is to remove the thinking from the kept turns in the application's own code, which doesn't involve the gateway's allowlist. Claude still reads those turns once their thinking is gone.